# Troubleshooting Claude's output: which Claude Cookbook recipe applies

Each entry pairs a symptom in a Claude API application with a 2024 recipe from the Claude Cookbook.

## The response ends before the content is finished

The content may be longer than the `max_tokens` limit. "Sampling responses from Claude beyond the max tokens limit", a tutorial from May 2024, produced responses past that limit by combining message continuation with prefill, a technique in which the reply picks up from text that you supply.

## The program needs JSON and receives prose

There are two approaches. One is prompting: "Prompting Claude for 'JSON mode'" (March 2024) obtains reliable JSON through prompting techniques and does not use constrained sampling. The other is tool use: "Extracting structured JSON using Claude and tool use" (April 2024) pulls structured JSON out of various inputs with Claude's tool use capabilities.

## Readers cannot check answers about a document

The March 2024 "Citations" recipe is meant for verification. It enables Claude to attach detailed source citations to its answers to document-based questions.

## Generated SQL does not fit the database

Check first whether Claude was given the schema. "How to make SQL queries with Claude" (March 2024) generates queries from natural language questions with the database schema as context. For further techniques, turn to "Text to SQL with Claude" (September 2024), which applies three: retrieval-augmented generation (RAG, or fetching relevant material for the prompt), chain-of-thought (step-by-step reasoning) and self-improvement.